**`permissions.denyInsteadOfPrompting`**

`permissions.denyInsteadOfPrompting` is a setting added in version 2.1.319 of Claude Code, Anthropic's agentic coding tool. It changes what happens to a tool call that would otherwise wait on a permission prompt: the call is denied, and the turn continues. The setting applies in terminal sessions, in subagents and in teammates.